**A project's skills-directory plugin didn't load in Claude Code**

If a plugin in your project's `.claude/skills/` directory isn't loaded in a terminal session and a row names another path that shadowed it, two skills-directory plugins are sharing one manifest name. Claude Code loads only one of the pair, and the project copy is the one that loses. The copy that wins is the one in your home directory, under `~/.claude/skills/`.